# Anatomy of a thinking block in the Claude API

A Claude API response carries its output as a list of blocks in `content`. When Claude thinks before answering, the list opens with thinking blocks, and the `text` and `tool_use` blocks come after them. Server tools add one variation: within a single response, further thinking blocks can appear after a tool result. The count isn't fixed. Some responses contain none, some contain one, and some contain several consecutive blocks. Each block has one job, holding either reasoning or a single progress update.

Two fields matter most, `thinking` and `signature`.

The `thinking` field is the readable part, and the `display` setting controls what it shows. Under `"summarized"`, it contains a condensed account of the key ideas instead of the raw reasoning. A separate model produces that summary, and the model that did the thinking is never given it. The output token count reflects the full thinking, so a short summary can sit beside a much larger number of output tokens. The field can also be an empty string, whichever `display` value is in use. Emptiness isn't a defect: a block that has a signature is valid.

The `signature` field is the machine-readable part. It contains the complete thinking in encrypted form. On later requests the API reads it for two purposes, to confirm that Claude authored the block and to restore the reasoning. Changing `display` has no effect on it, because the signature is identical for every display value. Application code should treat it as opaque, which rules out parsing it and rules out any assumption about how long it is.